**A Safety Case gives me message IDs, but my app has its own user accounts. How do I connect a flagged message to the person who sent it?**

Keep a mapping of your own. For Enterprise Frontier Safeguards (beta), Anthropic recommends recording the `id` of every Messages API response, the value that looks like `msg_...`, next to your own user ID. Each Safety Case lists the ID of each message it covers, so you can look those up in your logs.

It often pays to begin early, since your logs only cover requests made after you start logging. Another option is to set `metadata.user_id` on your requests to an opaque ID. That value comes back in the Transcript.